When an MCP tool's parameter handling grows convoluted, one remedy is to let the tool ask for information on demand instead of encoding every case in its signature. In the Model Context Protocol, this capability is called elicitation. The proposal SEP-1034 (created 2025-07-22, status Final) names the avoidance of complex API designs as the value that elicitations offer, and uses that as the starting point for its case for default values in elicitation schemas.